Years ago, someone on a solar-installer quoting tool wrote a small function that opens the AWS configuration, finds the region listed under the team's named profile, and hands it to the client that calls Claude on Amazon Bedrock. A new hire asks whether the function is still needed.

On the `anthropic` Python SDK 1.x, the lookup is built in. Honouring the AWS profile for region lookup is new in 1.x: `AnthropicBedrock` and `AsyncAnthropicBedrock` use the region configured for the boto3 session / `aws_profile`.

Two conditions matter before deleting the function. The profile is the last source, consulted after `aws_region=` and after `AWS_REGION` / `AWS_DEFAULT_REGION`, so a variable set in the environment wins over it. The profile also has to contain a region on every machine that runs the tool, because with no region from any source the client raises `ValueError` at construction.